**OAuth sign-in through an authenticating proxy in Claude Code**

Signing in to an OAuth Model Context Protocol (MCP) server through a proxy or gateway that requires a header, such as `X-API-Key`, needs Claude Code v2.1.299 or later. Pass the header under the name the proxy reads, using `--header`, the `headers` field, or a `headersHelper` (a command that generates headers). For a server supplied by managed MCP or a plugin, ask your administrator or the plugin's author to add it. Leave `Authorization` out: Claude Code treats a configured `Authorization` header as the server's credential and does not fall back to OAuth. Then sign in from your shell:

```bash
claude mcp login <name>
```